Devon, a purchasing coordinator on a Claude Team plan, heard that Claude can operate a computer. He started a task with the "Cowork" option, expecting that ability to be there, and it was not.

The feature he wants is computer use, and it comes with several conditions on Team and Enterprise plans. It is in beta, and it stays off until the organization turns it on. Some compliance settings rule it out entirely. Even when enabled on those plans, it does not work in tasks started with the "Cowork" option. It works in Claude Code and in chats in the unified Claude experience, which brings Chat and Claude Cowork together.

Devon should confirm that his organization has turned computer use on and that its settings allow it, then use one of the supported places instead of a task started with the "Cowork" option.